A consultant is scripting three kinds of Word documents: proposals for many different clients, a formal annual letter, and a guide people will read mostly on screen. She is stuck on which typefaces to pair for headings and body text.

The docx-js.md tutorial in the docx skill of the Resume Generator demo, in Anthropic's claude-agent-sdk-demos repository, lists three professional font combinations for documents made with the `docx` library.

Arial for both headers and body is described as the most universally supported, clean and professional, which suits her proposals. Times New Roman headers over Arial body text give classic serif headers with a modern sans-serif body, a fit for the letter. Georgia headers with Verdana body are described as optimized for screen reading with elegant contrast, so she chooses that pair for the on-screen guide.